# Running sessions and new sessions: when a Claude Tag Bundle change arrives

Timing is the part of Bundle administration that is easiest to misjudge. In Claude Tag, a Bundle is a named set of access (connectors, repositories, plugins, credentials, domains) with optional instructions for Claude, and it is attached to Slack channels or workspaces. The Claude Tag API, a beta for Claude Enterprise organizations only, can edit a Bundle's instructions and remove its attachments. The two operations treat sessions already in progress differently.

**An instruction edit applies going forward.** A Bundle holds a single instruction text, which all of its attachments share, so one update covers every channel and workspace where the Bundle is attached. A session receives the new wording only if it starts after the update. Any session that was running at that moment does not get it. The replacement text also has to follow the rules for Bundle instructions.

**A detach sends a notice but may leave things behind.** Each attachment is called a Bundle target. When one is deleted, Claude Tag informs the running sessions in that channel or workspace that their access changed. Those sessions might nevertheless keep the Bundle's plugins and instructions.

| Operation | Where it applies | Sessions already running |
|---|---|---|
| Update instructions | Every place the Bundle is attached | Do not receive the new text |
| Delete a Bundle target | That one attachment | Told of the change; might retain plugins and instructions |

To check an instruction edit, use a session begun after the update, because an older one says nothing about whether the edit worked. For a record of the change itself, look to the Claude Tag Activity Feed, where a Bundle change records events.